A real estate brokerage's engineer wrote a reconciliation job that compares the plugins his build system published with those present in the company's Claude Enterprise organization. On the first run it flags several entries as unknown, and he suspects a bug in his pipeline.

The extra entries have an ordinary explanation. The job reads the inventory from the Plugins API with `GET /v1/organizations/plugins`, and pipelines are not the only way plugins arrive. Members and administrators can add plugins directly in claude.ai, so the inventory might list plugins that none of the organization's pipelines created. His job should treat an unmatched plugin as a normal case and not as an error. If he wants to inspect one, `GET /v1/organizations/plugins/{plugin_id}/versions/{version}/content` downloads a version's files, using an Enterprise Admin API key with the `read:plugins` scope.